Priya, an equity research associate, has a spreadsheet where the totals look wrong, and she can't tell which formula is to blame. She wants Claude to look for mistakes without her having to describe each one.

The audit-xls skill covers this request. It belongs to the earnings-reviewer agent plugin in Anthropic's GitHub repository anthropics/financial-services, and it audits a spreadsheet for formula accuracy, errors and common mistakes.

Priya can ask in ordinary language, because the skill triggers on phrases such as "audit this sheet", "check my formulas", "find formula errors", "QA this spreadsheet", "sanity check this", "debug model", "model check", "model won't balance", "something's off in my model" and "model review". In her case, "something's off in my model" matches directly. The repository's agents draft analyst work product for review by a qualified professional, so Priya remains responsible for verifying the output.